The `model` parameter is set per agent in Claude Managed Agents (beta), so members of one multiagent team can run on different models. In an engineering-team pattern, the lead that plans and makes changes uses `claude-opus-5-6`, while the concurrency reviewer and the test writer both use `claude-sonnet-5-6`. These shortened Python calls leave out the prompts, tools and roster to show only the model choice:

```python
reviewer = client.beta.agents.create(name="Concurrency reviewer", model="claude-sonnet-5-6")
test_writer = client.beta.agents.create(name="Test writer", model="claude-sonnet-5-6")
lead = client.beta.agents.create(name="Engineering lead", model="claude-opus-5-6")
```